**Which Claude Code command removes session data, and which one leaves it**

To remove most of a developer's local Claude Code session data right away, an administrator signs in to the computer as that developer, quits Claude Desktop, exits every Claude Code session, and runs these commands in each environment the developer uses, such as Windows and WSL:

```bash
claude daemon stop --any
claude purge --all --yes
```

`claude purge` requires Claude Code v2.1.288 or later; on v2.1.126 through v2.1.287 the second command is `claude project purge --all --yes`. The purge still leaves some data behind. A command that is no substitute for it is `/logout`, which leaves session data on the computer.